Clustering incidents that keep recurring, supporting retrospectives and recommending systemic improvements make up one job in the Rootly plugin for Claude, a plugin whose listing includes learning from post-mortems among its aims. The job belongs to an analyst that looks at reliability patterns, and the plugin lists that analyst under the name `retro-analyst`.